**Q: Our agent regularly fills a 1M-token context window. What span size keeps the whole conversation in the trace?**

Plan for about 4 MB. With Full content in Claude API OpenTelemetry tracing, a span holds up to 0.75 MB of prompt and response content by default, which fits a 200k-token context window of English text. A full 1M-token window is larger than that, so it would be shortened.

If your observability platform accepts larger payloads, raise or remove the limit to keep long prompts and responses whole. Go the other way and lower the limit if the platform, or a proxy in front of it, rejects large requests. Many platforms and proxies have a 1 MB request limit, so check yours first.